`close-packet-[YYYY-MM]-summary.pdf` is the one-page summary that the month-end-prep skill in Anthropic's Small Business plugin exports alongside its close workbook. The month and the business name sit at the top. The page also carries the key figures (revenue, gross margin % and net income), the plain-English profit and loss narrative written in Step 7, and a count of open action items when there are any.